**Before and after: refactoring a token-delivery function in Python**

A back end supplies agent sandboxes with OAuth access tokens from Linked billing (Claude Platform OAuth, a Beta Service). Each token can bill one customer only. `store`, `assignments` and `sandbox` below are the app's own objects.

Before:

```python
def token_for(request):
    return store.access_token(request.json["customer_id"])
```

Here the sandbox states which customer it serves, so code inside it can ask for anyone's token. The customer has to be decided from the sandbox's own identity, such as its pod identity, and never from a value that it sends.

After:

```python
import json

def deliver(sandbox):
    customer = assignments[sandbox.pod_identity]
    token, expires_at = store.current(customer)
    path = sandbox.config_dir / "credentials" / "customer.json"
    path.write_text(json.dumps({
        "type": "oauth_token",
        "access_token": token,
        "expires_at": expires_at,
    }))
```

This sketch shows a plain write with no safeguards. Two things changed.

First, the lookup key is the pod identity, so each sandbox is sent the token of the customer it serves and no other.

Second, the token now goes into the credentials file of a configuration profile, which the Anthropic SDK, Claude Code and the Claude Agent SDK can read. The file has three fields: `type` is the string `"oauth_token"`, `access_token` is the customer's token (it looks like `sk-ant-oat01-...`), and `expires_at` is the expiry in Unix seconds, for example `1793635200`. The `credentials` folder shares a parent with `configs`, which holds the profile `customer.json`.

Call `deliver` once before the agent starts and again immediately after each refresh. The running agent needs no restart, because the SDK picks up the newly written token.